Comparing two apartments in a rental-search app produces two requests for the same rent-history function, one per address. The developer has been labeling each answer with the function's name, which cannot tell the two apart, and he considers pasting the address into the result text as a marker.

The Claude API already has a linking mechanism. Every `tool_use` block, in which Claude requests a tool call, carries a unique `id`. The `tool_result` block that answers it repeats that value in `tool_use_id`, tying the output to the exact call that asked for it. In Python, with `run_tool` as his own dispatch function:

```python
tool_results = []
for block in response.content:
    if block.type == "tool_use":
        result = run_tool(block.name, block.input)
        tool_results.append({
            "type": "tool_result",
            "tool_use_id": block.id,
            "content": json.dumps(result),
        })
```

Both requests share `block.name`, but each has its own `block.id`, so each rent history pairs with the address that Claude asked about.